Five approvals of the same deviation is the point at which Anthropic's commercial-legal plugin proposes a playbook update. The aim is for the playbook, the team's recorded contract positions, to match how the team actually practices. The change arrives as a proposal rather than an automatic edit. Watching for this kind of pattern is the work of the plugin's `playbook-monitor` agent, part of the claude-for-legal repository.